**Q: Roughly how much money does fallback credit save? A concrete number would help me decide whether to build it.**

Here is one worked case for fallback credit, the beta Claude Messages API feature (`fallback-credit-2026-07-01`) in which a refusal returns a token that discounts a retry on another model. Assume that 100,000 tokens were cached and that the fallback model charges $5 USD per million input tokens. Caching those tokens again on the fallback model costs $0.625 USD when the retry has no token. Sending the token brings that to $0.05 USD.

Treat those figures as an illustration only. The price of a cache read differs by model, so calculate with your own fallback model's prices. The refusal itself and the retry's other tokens are still billed normally.